# Worked example: approving a Barcelona trip with MCP elicitation

Elicitation in the Model Context Protocol (MCP), version `2026-07-28`, lets a server ask the user for input in the middle of a request. Here a travel server handling a `bookVacation` tool call needs final approval, so it returns an `InputRequiredResult` whose `inputRequests` field holds this form mode request, shown with two of its fields:

```json
{
  "bookingConfirmation": {
    "method": "elicitation/create",
    "params": {
      "mode": "form",
      "message": "Please confirm your Barcelona vacation booking: flights June 15-22, beachfront hotel, total $3,000.",
      "requestedSchema": {
        "type": "object",
        "properties": {
          "confirmBooking": { "type": "boolean" },
          "seatPreference": {
            "type": "string",
            "enum": ["window", "aisle", "no preference"]
          }
        },
        "required": ["confirmBooking"]
      }
    }
  }
}
```

The message summarizes the trip. Besides seat selection, the form can offer room type and travel insurance.

The traveler has three ways to respond. Filling in the controls produces the `accept` action, explicitly refusing produces `decline`, and dismissing the request without choosing produces `cancel`. Before answers go back, the client validates them against `requestedSchema`. It then retries the tool call with a new `id`, the server's exact `requestState` value, and this `inputResponses` value:

```json
{
  "bookingConfirmation": {
    "action": "accept",
    "content": { "confirmBooking": true, "seatPreference": "window" }
  }
}
```

With this answer the server books the trip. It would leave the trip unbooked after a `decline`, after a `cancel`, or after an answer of no. That last case means the server has to read the content as well as the action: an `accept` carrying `"confirmBooking": false` is a no.

Later in the booking, the server can elicit more: traveler details for the flights, special requests for the hotel, or emergency contact information.